Two colleagues at a solar installer test the same quoting assistant on Microsoft Foundry. For one of them, uploading a roof survey and having Claude run the sizing math works. The other gets a 400 from identical code.

The difference is the deployment's hosting option. Foundry has Hosted on Anthropic and Hosted on Azure deployments, and four features need Hosted on Anthropic: code execution, Agent Skills (Messages API), programmatic tool calling and the Files API. On Hosted on Azure, each of them returns a 400. This assistant uses the Files API and code execution, so the fix is to point it at a Hosted on Anthropic deployment.

If the team later adds lookups of panel specifications, Hosted on Azure limits it to the basic web tools, `web_search_20250305` and `web_fetch_20250910`.